**From first Doc to later revision: the sequence in `k12-lesson-differentiation`**

The `k12-lesson-differentiation` skill (GitHub repository anthropics/k12-teacher-skills) gives Claude an order of work for the final stages of a tiered lesson. Content lives in `differentiation.json`. It is rendered as Claude Docs and as artboards, one artboard per printed page, on a Design canvas.

**Writing.** The teacher plan is the first Doc made. Every Doc carries the lesson and the document's name in its title and reproduces that document's full content in the order `differentiation.json` gives, with a `number_line` placed as a picture. Claude reads the first Doc back before it writes the others. A document whose Doc can't be created becomes Design pages, and the teacher hears nothing about Docs.

**Checking.** Before handover, Claude reads the Docs and artboards back, compares them with `differentiation.json` and fixes any mismatch. Each worksheet should set the tasks the plan says it does: the same number of tasks, with the same numbers and level of thinking. Only scaffolding and extension differ between groups. The exit ticket should read the same wherever it appears.

**Delivering.** Claude says in plain words what it made and where, and includes the links. It tells the teacher they can print after exporting to PDF and asks for any changes they want. Tools and formats go undiscussed.

**Revising.** A later change starts in `differentiation.json`. In a Doc, Claude edits just the affected part. Text that reads differently from what Claude wrote was changed by a person and is left alone unless it is the part Claude was asked to change. On the canvas, Claude reads each affected artboard, keeps the teacher's edits, changes only what was asked and never recreates the canvas.